Pods that were scaled down keep coming back, and a manual edit has reverted itself. An engineer at a water-meter manufacturer is trying to replace the sample server API key on a Kubernetes deployment of self-hosted Claude Managed Agents, a required step before upgrading from 0.17.0 or earlier. The cluster is managed from Git by Argo CD.

If a tool such as Argo CD manages your deployment, its automated sync can undo your changes and restart what you stop. The key replacement involves both kinds of action: setting `CMA_SERVER__API_KEY` in the `cma-server-keys` Secret and scaling the server's Deployment to zero.

Turn off the automated sync before you start. Leave it off until two conditions hold: everything runs again, and the tool's source matches what you deployed.